# Troubleshooting: the `query()` loop throws at the end of a TypeScript Agent SDK conversation

**Symptom.** A TypeScript application uses streaming input, meaning it passes an async generator of user messages as the `prompt` of `query()` so that one session handles several messages. The `for await` loop prints a result with an error subtype, and an exception follows.

**Cause.** Every response from Claude finishes with a result message, and the `subtype` on that message reports the outcome, for example `success` or `error_during_execution`. When the last response of the session ends in an error result, the TypeScript loop first yields the result and afterwards throws.

**Why it happens only sometimes.** Position in the conversation decides it. An error result for an earlier response doesn't throw while the generator still has messages to send. One source of error results is `interrupt()`: a response that you interrupt ends with `error_during_execution`. The session itself stays open after an interrupt, and Claude can answer a later message in it. If the interrupted response turns out to be the last one, its error result is followed by the throw.

**Fix.** Put the loop inside `try`/`catch`. Here `messages()` stands for your prompt generator:

```typescript
import { query } from "@anthropic-ai/claude-agent-sdk";

try {
  for await (const message of query({ prompt: messages() })) {
    if (message.type === "result") {
      console.log(`Response finished: ${message.subtype}`);
    }
  }
} catch (error) {
  console.error("The last response ended in an error result", error);
}
```

The result arrives before the exception, so the logging line still records the subtype.

**Continuing afterwards.** To carry on with the same conversation after the throw, start a new `query()` call that resumes the session.